Working in the `anthropics/claude-code` repository, a maintainer wants to add one more kind of refusal to the built-in plugin that serves organizations under HIPAA, and she needs to know which places to touch.

The plugin is the `hipaa-default` mod, whose source is in `mods/hipaa-default`. A mod's behaviour lives in a hooks module, and each of this mod's rules is added in three steps:

1. Write one file under `hooks/rules/`, alongside `blocked-tool.ts`, `unread-ceiling.ts` and `direct-call.ts`.
2. Add one hook, with its `.catch`, in `hooks/register.ts`.
3. Add one row to the rules table in the mod's README, which has the columns Rule, Event and What it holds.

The `.catch` handles the case where a hook fails: in `hipaa-default`, it refuses and passes the same callers as the hook does.